Listing results, getting an AI result and getting an agent result are the actions named by three tools that share one prefix: `ai_results_list_results`, `ai_results_get_ai_result` and `ai_results_get_agent_result`. The trio sits beside two contact tools and three meeting tools, for a total of eight. All of these come from Zocks, whose entry in the Claude marketplace concerns the client data that financial advisors rely on.